Zoom has just answered Hyun-woo's backend with fresh credentials for a sales coaching app, and he has to decide what to keep, what to throw away, and what to tell the frontend.

The Zoom plugin's In-Client OAuth example (zoom-apps-sdk skill, in Anthropic's knowledge-work-plugins repository) handles a successful token exchange like this:

```javascript
// Store tokens securely (session, Redis, or database)
req.session.tokens = {
  access_token: tokenResponse.data.access_token,
  refresh_token: tokenResponse.data.refresh_token,
  expires_at: Date.now() + (tokenResponse.data.expires_in * 1000)
};

// Clean up PKCE data
delete req.session.codeVerifier;
delete req.session.state;

res.json({ success: true });
```

It saves the access token, the refresh token and an expiry time computed as `Date.now()` plus `expires_in * 1000`. The example uses the server session and notes that tokens should be stored securely in a session, Redis or a database. The code verifier and state are then deleted. If the exchange fails, the endpoint logs the error and returns HTTP 500 with 'Token exchange failed'.